A test runner exposed as a custom tool has produced the line "All 42 tests passed.", and the agent in a Claude Managed Agents session (beta) needs to receive it. This assumes the permission check came first: the event's `evaluated_permission` was not `deny`, and any `ask` was confirmed before execution. In Java, the output travels as a custom tool result event sent to the session:

```java
client.beta().sessions().events().send(session.id(), EventSendParams.builder()
    .addEvent(BetaManagedAgentsUserCustomToolResultEventParams.builder()
        .customToolUseId("sevt_abc123") // the agent.custom_tool_use event's id
        .addTextContent("All 42 tests passed.")
        .build())
    .build());
```

The class that carries the output is `BetaManagedAgentsUserCustomToolResultEventParams`. A denied call would get neither an execution nor this event.